**How do I lock a feature for just one person in the Claude for Office add-in?**

Return `disabled_features` from your bootstrap endpoint, the HTTPS GET handler you host that the add-in calls at startup to get per-user JSON config. The value is a JSON array of feature slugs, drawn from the same vocabulary as the `disabled_features` key in the add-in manifest:

```json
"disabled_features": ["skills.authoring"]
```

Watch how the two layers combine. The bootstrap array replaces the manifest's list for that user and does not add to it. If your manifest locks slugs for the whole organization, repeat those slugs in the per-user array. The `/claude-for-msft-365-install:bootstrap` command in the anthropics/financial-services repository documents this key.